With a stack of finished quizzes and one planning period, a third-grade teacher is deciding whether tomorrow calls for a single reteach group or several different conversations. The `k12-check-for-understanding` skill from Anthropic's `anthropics/k12-teacher-skills` repository ends its teacher guide with a box for this decision, headed "What to look for across responses" and marked up as `<div class="look-for">`.

The box is 2–3 sentences, grounded in the coherence map, and the skill tells Claude to make it asset-based. It distinguishes two situations. In the first, a shared pattern points to one prior-grade gap, and those students can all be routed to it together. In the second, the responses show scattered on-grade confusions, each needing different handling. The item tables earlier in the guide interpret single answers; this box helps her read the class's responses as a set.